**Q: Which accessibility checks does Claude Academy's UX lesson want me to run on an AI-built UI?**

Three of them. The Accessibility criterion in "Discernment for user experience", Lesson 7 of "AI Fluency for Builders", asks whether the interface passes:

- color contrast checks
- screen reader checks
- keyboard navigation checks

The criterion lists all three together, so good contrast alone does not answer it. These checks go with the lesson's warning that AI does not get accessibility right by default: builders are told to specify accessibility and then audit what they get back.